**Prerequisites for Claude Models on Google Cloud (Anthropic managed) in Claude Code**

Claude Models on Google Cloud (Anthropic managed), the Claude API that Anthropic runs through a Google Cloud project, has several prerequisites in Claude Code. You need Claude Code v2.1.307 or later and a Google Cloud project whose account setup is complete. You also need the project ID and the workspace ID, which begins with `wrkspc_`. The gcloud CLI is required only if you sign in with a Google account; a service account key file does not call for it.